**Q:** A while back I got clever and turned `.git/index` into a symlink. Now Claude Code complains that `git could write through a symbolic link in it`. Do I have to re-clone the whole repository?

**A:** The fix is smaller than that. When Claude Code reports `git could write through a symbolic link in it` and you made `.git/index` a symlink, replace the symlink with a copy of its target, meaning the thing that the link points to. The same remedy applies if you made an entry in `.git/objects` a symlink: put a copy of the target where the link was. Check both places if you've linked more than one thing. This fix is for the case where you created the symlink yourself.